An untargeted `user.interrupt`, sent at the session level with no `session_thread_id`, makes no exception for a consultation in progress in Claude Managed Agents (beta). It halts the session the way it normally does, stopping every thread, and the primary thread is among them. The advisor thread, where the advisor model was preparing mid-turn guidance, is terminated, and the agent receives no advice from it. Abandoning just the consultation requires an interrupt that names the advisor thread.